During final bidding, an associate is asked what happens to the fund's payoff if it pays one more turn of earnings and sells for one less. She expects similar questions on growth, borrowing and timing.

The returns-analysis skill in Anthropic's anthropics/financial-services repository has Claude build four two-way sensitivity matrices, which are grids that vary two assumptions at once:

- Entry multiple vs. exit multiple, with a template running entry 7x to 10x against exit 6x to 10x.
- EBITDA growth vs. exit multiple, at fixed entry.
- Leverage vs. exit multiple, at fixed entry and growth.
- Hold period vs. exit multiple.

Every cell shows both IRR (internal rate of return) and MOIC (multiple on invested capital) in "IRR / MOIC" format. To answer the first question, she could compare the Entry 8x, Exit 8x cell with the Entry 9x, Exit 7x cell.